Two setup gaps can stop a Claude for Government organization owner from mapping directory groups, and both go to the tenant administrator. When there are no groups at all to choose from, the administrator should assign groups to the Claude for Government application in the identity provider and run a provisioning sync. When the tab itself is absent from the admin portal's navigation, no directory has been connected, because automatic directory provisioning for the tenant is the condition for showing the Group mappings tab.